How should a cheap model and a strong one split the work in a tool for genealogy hobbyists? Its developer has two jobs in mind. One is an agent that builds a family tree step by step and occasionally hits conflicting records. The other summarizes hundreds of old parish entries.

When combining Claude models on Claude Platform, two patterns are common, and each job matches one of them.

- **Executor with advisor:** the executor does the task and escalates hard decisions to the advisor. This suits tree-building, where a conflict between two birth dates gets escalated.
- **Orchestrator with workers:** the orchestrator delegates bulk work to lower-cost workers. This suits the parish summaries.

Both are multimodel strategies, which pair a lower-cost Claude model with a frontier model so that most tokens are billed at the lower rate.